**Is there a full list of keys for `computer_toolset_20260801`?**

*Our code reviewer wants to know which keys are legal on the computer use declaration, and whether `allowed_callers` takes anything besides direct.*

Four keys are accepted on the computer use toolset's entry in the Claude API `tools` array. Only `type` is mandatory, and its value is `computer_toolset_20260801`. The other three are optional:

- `configs` holds settings for individual member tools such as `zoom` or `screenshot`.
- `cache_control` places a prompt caching breakpoint at the toolset definition.
- `allowed_callers` has a single valid value for this toolset, `["direct"]`.

If your reviewer sees any other value in `allowed_callers`, it needs to change. The smallest valid declaration is just the type:

```json
{ "type": "computer_toolset_20260801" }
```